Marit is writing the release checklist for her team's iOS app, which shows a Zoom virtual agent in a webview. Her list covers opening the screen and handling links, and she asks what has to happen when the screen is closed for good.

The virtual-agent skill in the partner-built Zoom plugin for Claude ends its iOS WKWebView lifecycle with a seventh step: "Remove message handlers during teardown." This step is the counterpart of step three, where message handlers are registered before navigation. Handlers are added early in the webview's life and taken away at its end.

For her checklist, Marit adds a final item: confirm that the teardown code for the webview removes the message handlers that were registered during setup. It sits after the items for processing callbacks in `userContentController:didReceiveScriptMessage:` and routing navigation and external links.